An internal wiki at a comic-book distributor has a table of every external feature in use, with columns for release stage, header and where it runs. A developer adding an agent that writes weekly preorder digests on a timer needs to fill in a new row.

The feature is scheduled deployments, part of Claude Managed Agents, which lets an agent start sessions on a recurring cron schedule. Its status is beta, and its beta header is `managed-agents-2026-04-01`.

Three platforms support it, each at beta status:

- Claude API
- Claude Platform on AWS
- Claude Models on Google Cloud (Anthropic managed)

Moving between these platforms does not lead to a non-beta version. In the Python SDK the status shows in the method path, `client.beta.deployments.create`. On Claude Platform on AWS, the agent must additionally be created with `execution_identity`, naming an IAM role.